Product owners at a telecom operator each want a small widget showing only the security results for the product they look after, arranged the way Claude Enterprise administrators see them. The developer hunts for a field to filter on.

No field reproduces that arrangement. The Security posture page groups controls by product, and those groups cannot be rebuilt from the response of the Compliance API Security posture endpoint (`GET /v1/compliance/organizations/{organization_id}/security_posture`). The response has one grouping field, `section`, with values such as `identity_access`, and the page does not form its groups from sections alone.

A breakdown by `section` is still possible:

```python
from collections import Counter

def passed_by_section(body):
    return Counter(c["section"] for c in body["controls"]
                   if c["rating"] == "passed")
```

Its rows differ from the page's rows, so the widgets should be labelled by section and not presented as the page's product groups.